**`node server.mjs` after adding an MCP App**

`node server.mjs` starts the JavaScript quickstart MCP server for Claude, the one that exposes the `roll_dice` tool. Once `server.mjs` has been edited to add an MCP App (interactive UI rendered inside a Claude conversation), the running process has to be restarted to load the changes. Press `Ctrl+C` in the terminal where it runs, then run the command again from the `mcp-quickstart` folder:

```bash
node server.mjs
```

On startup it prints the same line as before the edits:

```text
quickstart-server listening on http://localhost:3000/mcp
```